Getting readable reasoning from Claude Sonnet 5.5 while it picks tools takes two settings alongside the tool list. A summary of the reasoning has to be requested, because the model's default leaves thinking text empty. Effort also matters, since at lower levels the model may skip thinking on easy requests, and `"xhigh"` makes small examples reliably produce thinking blocks. In the Anthropic Python SDK these settings are `thinking={"type": "adaptive", "display": "summarized"}` and `output_config={"effort": "xhigh"}`, the combination that the Claude Cookbook uses:

```python
import anthropic

client = anthropic.Anthropic()
response = client.messages.create(
    model="claude-sonnet-5-5",
    max_tokens=16000,  # includes thinking tokens
    thinking={"type": "adaptive", "display": "summarized"},
    output_config={"effort": "xhigh"},
    tools=tools,
    messages=[...],
)
```